The Legal Builder Hub `uninstall` skill, from Anthropic's claude-for-legal repository, restricts Claude to removing community skills that were installed through the hub. To verify this, Claude checks the installed starter pack table in CLAUDE.md and the hub's install log:

```
~/.claude/plugins/config/claude-for-legal/legal-builder-hub/install-log.yaml
```

If the named skill is not recorded there, Claude is to refuse the uninstall and tell the user.